Tomasz writes simulation code on an Ubuntu workstation in a university lab. He has seen classmates on Macs use a Claude app with a sidebar of coding conversations and a visual view of changes, and he assumed that nothing similar existed for his machine.

Claude Desktop is available for Linux, and it is in beta. It installs on Ubuntu and Debian, either with apt or from a .deb package. Tomasz's Ubuntu workstation qualifies, and so does the Debian box that his lab partner uses. Once the app is installed, he launches Claude, signs in, and clicks the **Code** tab, which is where Claude Code lives inside the desktop app. When he recommends it to the rest of the lab, he mentions the beta status of the Linux version.